Whenever she edits the list of sites that Claude may reach, Hannah messages the whole engineering floor to quit and reopen the app. She wonders if the interruption is still needed.

In Claude Desktop on third-party (3P), version 20.3155.0 or later, a running app applies a changed `allowedEgressHosts`, the egress allowlist, without a restart after its next configuration check. Open chats, tasks, and Code sessions use the new list from the next message.

Some sessions are excepted. Code sessions over SSH, in WSL, or with background work keep the old list until they start again. For that reason the app still asks the user to restart when Hannah removes a host. The new list also waits for the restart if the configuration comes from the Enterprise Admin Console or a bootstrap server and another changed setting needs one.